**Specification: subcommands for an internal vault admin tool (Go, Claude Managed Agents)**

The tool wraps the beta vault calls in the Anthropic Go SDK. A vault stores the credentials that Managed Agents sessions use for MCP servers.

**`create`** takes a name and an external user ID. The name becomes the vault's readable label, and the ID is stored in metadata, a map of string keys to string values.

```go
vault, err := client.Beta.Vaults.New(ctx, anthropic.BetaVaultNewParams{
    DisplayName: "Alice",
    Metadata:    map[string]string{"external_user_id": "usr_abc123"},
})
```

**`connect-slack`** takes a vault ID and OAuth values for `https://mcp.slack.com/mcp`. It calls `client.Beta.Vaults.Credentials.New` with `ctx`, `vault.ID` and an `anthropic.BetaVaultCredentialNewParams`. The label is wrapped here, `DisplayName: anthropic.String("Alice's Slack")`, unlike the vault's label above. `Auth` is a union, and its `OfMCPOAuth` variant points to an `anthropic.BetaManagedAgentsMCPOAuthCreateParams`.

**`rotate`** takes a vault ID, a credential ID and new tokens. It must build its own params, because the SDK's types differ by operation:

- `connect-slack` uses `BetaVaultCredentialNewParamsAuthUnion`, `BetaManagedAgentsMCPOAuthCreateParams` and `BetaManagedAgentsMCPOAuthRefreshParams`, and assigns tokens as plain strings.
- `rotate` uses `BetaVaultCredentialUpdateParamsAuthUnion`, `BetaManagedAgentsMCPOAuthUpdateParams` and `BetaManagedAgentsMCPOAuthRefreshUpdateParams`, and wraps tokens in `anthropic.String(...)`.

**`archive`** takes only a vault ID from the operator. The SDK call still has a third argument, an empty struct, and its first return value is discarded.

```go
_, err = client.Beta.Vaults.Archive(ctx, vault.ID, anthropic.BetaVaultArchiveParams{})
if err != nil {
    panic(err)
}
```

`create` should print `vault.ID` and `connect-slack` should print `credential.ID`, since later subcommands take those values as input.